Two developers at a veterinary scheduling startup size the same appointment-reminder prompt and get numbers that disagree. Their scripts are identical except for one line: one names Claude Sonnet 4.6 and the other names Claude Fable 5.2.

Both results are valid. The Claude token counting endpoint, which estimates a request's input size before it is sent, has no tokenizer of its own. A tokenizer is the scheme that splits text into tokens, and the endpoint applies the one belonging to the `model` in the request. Claude Fable 5.2 uses the tokenizer introduced with Claude Opus 4.7, which counts roughly 30 percent higher than models before Opus 4.7, depending on content. The useful number comes from passing the model that will receive the prompt, as in this Python call:

```python
import anthropic

client = anthropic.Anthropic()

response = client.messages.count_tokens(
    model="claude-fable-5-2",
    messages=[{"role": "user", "content": "Write a reminder for a cat's dental checkup."}],
)

print(response.json())
```

The response holds `input_tokens`, an estimate under that model's tokenizer.